# Design note: rolling out Claude Tag on Slack Enterprise Grid

This note covers two decisions for an organization on Slack Enterprise Grid that is moving from the earlier Claude in Slack to Claude Tag: how to handle the existing install, and where to keep custom skills.

## The existing install

The plan does not include uninstalling the app. Two situations call for installing over or refreshing it:

* **Lost connection.** On Enterprise Grid an earlier install can lose its connection, after which `@Claude` stops responding in every workspace. A reinstall refreshes it without an uninstall. Someone then sends `@Claude connect` again in a channel of the workspace, and the workspace is paired with the new code.
* **Missing permission.** If the install predates a permission Claude now uses, `@Claude connect` reports that at pairing. A Slack admin opens the install link in the reply and approves the consent screen, which installs over the existing app.

Pairing is run from setup at `claude.ai/admin-settings/claude-tag`. Once a workspace is paired, its channels and linked-user DMs answer with the New version, meaning Claude Tag, by default.

## Where skills live

| Goal | Placement |
| :- | :- |
| Skills tied to one codebase | The repository's `.claude/skills/` folder |
| Skills for every channel in a workspace, or in all of Slack | A skills repository |

The first option has conditions. Skills in `.claude/skills/` apply only in threads that have that repository. An admin must add the repository to a bundle that applies to the channel, and users must name the repository in the thread's first message. Skills that many teams across the Grid need belong in a skills repository.